**Q: Models improve so fast that I assume anything I learn about AI limitations will be obsolete soon. Is there any point in studying them?**

There is, because only part of the picture moves. Claude Academy's AI Capabilities and Limitations course builds its mental model on four properties of AI, each treated as a continuum. It acknowledges that models will keep changing, but it separates two things. The shape of the properties stays stable and remains useful. The exact boundaries, meaning where the lines sit on each property, keep shifting as models improve. The course's advice is therefore to keep testing the edges. You hold on to the four properties as your model and keep rechecking where the limits currently fall.